**Comparison: an assessment result and a STOP result in privacy-legal triage**

The use-case-triage skill, part of the privacy-legal plugin in Anthropic's claude-for-legal repository, closes its output differently depending on how it classifies a processing activity. PIA REQUIRED and DPIA MANDATORY call for a privacy impact assessment or a data protection impact assessment. STOP marks a direct conflict with the privacy policy.

| | PIA REQUIRED or DPIA MANDATORY | STOP |
|---|---|---|
| Reasoning (1-3 sentences) | What creates the obligation | Which specific policy commitment or principle is in conflict |
| Main block | A table of conditions before proceeding | The named conflict and what has to change |
| What follows | An offer to start the PIA now | Redesign the activity, or update the privacy policy |

For an assessment result, each row of the conditions table gives a requirement, an owner and a done checkbox. Sample rows include a PIA in full DPIA format owned by privacy counsel, consultation with the data protection officer (DPO) on the DPIA mandatory track, and a consent mechanism built and tested by Product. When GDPR is in the team's regulatory footprint, the output also states the lawful basis: Consent, Contract, Legitimate Interest or Legal Obligation, or else "unclear — needs determination in PIA." Claude is told always to finish by offering to begin the PIA. A yes loads the `pia-generation` skill in the same conversation, while a no leaves the triage result standing.

For STOP, the policy update option carries a condition: someone must review whether the update is itself consistent with lawful basis. Claude is also told not to offer a path forward where none exists, and to say so when the processing can't be reconciled with stated commitments or lawful basis.

A PROCEED result uses the same short reasoning field to explain what makes the activity safe under current policy.